**Secret or personal data removal: order of steps (Claude API)**

Removing a secret or personal data that must be deleted takes priority over keeping Claude's thinking valid. On models with preserved thinking, first take the text out of the message that holds it and out of every message and summary repeating it. If a compaction block, the summary returned by on-demand compaction, contains it, delete that block and start from a summary of your own. Next, delete each `thinking` and `redacted_thinking` block after the text's first appearance. For text that was in `system` or `tools`, this means all such blocks.